Halfway through setup, Olivia, a corporate secretary, was called into a board meeting. The next morning she wonders whether she must start over.

The corporate-legal plugin's cold-start-interview skill, from Anthropic's claude-for-legal GitHub repository, begins with a cold-start check. Claude is told to read `~/.claude/plugins/config/claude-for-legal/corporate-legal/CLAUDE.md` and act on its state:

- If the file does not exist, the interview starts.
- If it contains `<!-- SETUP PAUSED AT: -->`, Claude greets the user and offers to resume from that section.
- If it has `[PLACEHOLDER]` markers but no pause comment, the template was never completed, and Claude offers to start fresh or resume where the placeholders begin.
- If it is populated, with no placeholders or pause comment, setup is skipped unless `--redo` or `--module [name]` is given.

If Olivia's file has the pause comment or leftover placeholders, she is offered a way to resume.